`AsAny()` appears twice in the Claude API Go SDK's pattern for printing streamed text, once in each of two nested type switches. The outer switch runs on `event.AsAny().(type)` and matches `anthropic.ContentBlockDeltaEvent`. The inner one runs on `eventVariant.Delta.AsAny().(type)` and matches `anthropic.TextDelta`, whose `Text` field is what gets printed. The `stream` variable below is the value returned by `client.Messages.NewStreaming`.

```go
for stream.Next() {
    event := stream.Current()
    switch eventVariant := event.AsAny().(type) {
    case anthropic.ContentBlockDeltaEvent:
        switch deltaVariant := eventVariant.Delta.AsAny().(type) {
        case anthropic.TextDelta:
            fmt.Print(deltaVariant.Text)
        }
    }
}
if err := stream.Err(); err != nil {
    log.Fatal(err)
}
```